OnChainDiligence is listed in the Claude marketplace on claude.com, where its page offers an "Add to Claude" option. The listing describes it as independent evidence and reconciliation infrastructure for autonomous-agent payments. Its stated use covers two points in time: inspecting an autonomous payment before the payment is executed, and independently verifying evidence afterward.